Amara works behind her company's web filter and wants the newest Claude Code. She runs `claude update`, and it reports `did not return a version`. The same message can come from `claude install`.

The first step is to see what the download server returns to her machine:

```bash
curl -s https://downloads.claude.ai/claude-code-releases/latest
```

In PowerShell the command must start with `curl.exe` instead of `curl`, because PowerShell aliases `curl` to `Invoke-WebRequest`:

```powershell
curl.exe -s https://downloads.claude.ai/claude-code-releases/latest
```

The output should be a version number. If it is anything else, `downloads.claude.ai` has to be allowed through the network filter or proxy. Amara gets something other than a version number, asks IT to allow that host, and then retries `claude update`. Someone who hit the message during `claude install` would retry the install.